**Classifier attributes on Claude Code's tool decision event**

Claude Code logs the OpenTelemetry event `claude_code.tool_decision` when a tool call is accepted or rejected. In auto mode, a classifier can decide calls, and two attributes describe its part: `classifier_verdict` and `classifier_category`. Both require Claude Code v2.1.301 or later.

`classifier_verdict` records what the classifier decided, but many events leave it out. The attribute is absent in these situations:

- A permission rule, allow or deny, settled the call.
- Auto mode approved the call without consulting the classifier.
- In Code Mode, the classifier's review of the code already covered the call.
- The user answered the prompt that Claude Code shows after repeated blocks.
- A `-p` run without `--permission-prompt-tool` reached repeated blocks and had nobody to answer a prompt. Claude Code denies that call, and the event reports `decision` as `"reject"` and `source` as `"config"`.

`classifier_category` names the reason for a block. Its value is the policy or built-in rule the classifier cited, written in lowercase with underscores, so the Data Exfiltration rule becomes `"data_exfiltration"`. It is emitted only with `OTEL_LOG_TOOL_DETAILS=1`, and only when two conditions hold together: `classifier_verdict` is `"block"`, and the classifier gave exactly one name that Claude Code recognizes as a policy or built-in rule. A block that names two rules therefore has no category.

Older releases filled the attribute in less often. Before v2.1.302, a block decided by server-side classifier review carried no `classifier_category`. Before v2.1.323, blocks that named a policy carried none either. A count of blocks by category across mixed versions will undercount those cases on the older installs.